**Optional headers when creating a Claude API service account**

A request that creates a service account through the beta Claude API endpoint `POST /v1/organizations/service_accounts` can include a version string and a list of beta values, and neither is mandatory. The string, for example `2026-10-21`, goes in the `anthropic-version` header. The list is an array of `AnthropicBeta` values and goes in the `anthropic-beta` header. What the request cannot skip is an `org:admin`-scoped OAuth access token, since Admin API keys are not accepted.